"Claude for Nonprofits: An Admin's Guide to Data Handling and AI Policy" is an on-demand webinar from Anthropic. Its intended viewer is the admin in charge of a nonprofit's Claude settings. The webinar offers that person two things: answers about data handling, given in writing, and an AI use policy that runs to one page.